**Invoiced billing: three differences after testing**

Invoiced billing, where Anthropic invoices an organization for API usage and the organization buys no prepaid credits, changes three things for that organization's Linked billing app once testing is over. First, Anthropic doesn't review the app when it's published. Second, publishing calls for neither a proven domain nor a homepage. Third, edits to the live app save with no domain check, confirmation, or review. Linked billing is part of Claude Platform OAuth, which is in beta.